Step 4 of the Claude for Manufacturing `custom-connector` skill fixes the reply order for a plan or "can you connect X" request. First comes the recommendation: each system's path in plain words, why, and that it is conditional on what is still open. Second is honest connection status: nothing is connected, what the run confirmed, and each open condition. Three first questions follow, each labelled with who answers it, then a short comparison of manual, export and API, and last the location of the connection plan. The reply has no tier-by-tier walk and never claims a check the plan does not show.